**Our dashboard should show activity events next to chats, sessions, users and org settings from Claude Enterprise. Is that several credentials, or is there one kind that covers the lot?**

One kind covers it: the Compliance Access Key. It's the key type for full Compliance API access, meaning the Activity Feed plus chats, files, projects, sessions, users, organization metadata, and organization settings.

Two details decide how you get one. It's created in claude.ai, not in Claude Console, and the person creating it must be the primary owner or an organization owner. If you hold neither role, ask someone who does. The other key type, a Console Admin API key made by an organization admin in Claude Console, gives Activity Feed access but can't carry the scopes for the content and directory endpoints your dashboard needs.